The allowlist filter strips prompt and tool content from telemetry that Claude for M365, the Claude add-ins for Excel, PowerPoint, Word, and Outlook, sends to Anthropic's collector. In a Claude Enterprise organization, traces and diagnostic logs take that path, and not the path to your OpenTelemetry collector, while the add-in is waiting for its Claude admin console collector settings. If all four reads of the settings fail, that routing continues until a later read succeeds, usually when the add-in next loads.